The firewall team at a museum wants to close the old outbound path to Anthropic on the same afternoon that a new HTTP forward proxy goes live. The museum's collections assistant already depends on a running MCP tunnel stack in Claude Enterprise, and its connection checks are passing.

The developer should ask them to wait. Passing connection checks prove little here, because a tunnel client that lacks the forward proxy's address simply connects straight to Anthropic and still passes the Verify checks, such as finding `relay authenticated` in its log. That client loses its connection once the network team or the egress policy closes the direct route.

The tunnel client's `doctor` command shows how the client really connects to Anthropic. The direct route stays open until `doctor` confirms that the client goes through the forward proxy, and only then can the firewall team remove it.